**The MCP specification release cycle**

The Model Context Protocol (MCP) specification has a recurring release schedule defined by SEP-3398, "Release Cycle Updates." A SEP is a numbered MCP proposal, and this one is of the Process type. Kurtis Van Gent wrote it and also sponsored it on behalf of the Core Maintainers. It was created on 2026-09-17, tracked as PR #3398, and accepted on 2026-10-14, so its status is Accepted. Its purpose is a predictable release cycle.

Two durations describe the schedule, and they are easy to confuse. The interval between releases is six months: a specification release generally lands on the last Tuesday of March and the last Tuesday of September. The word "generally" matters, because release managers confirm the exact date in the calendar published for each cycle. The length of a single cycle is eight months, starting eight calendar months ahead of the target release date. Those months divide into three phases: two months of planning, a defined window for Core Maintainer review, and stabilization before publication.

The proposal answered two gaps in existing MCP policy. The SEP guidelines already defined sponsorship, review, acceptance, and finalization, but none of those stages was attached to a recurring calendar. The SDK tiering policy expected Tier 1 SDK support before a specification release, yet timelines were agreed separately for each release. With explicit milestones, a contributor can tell when priorities are set, when a proposal can receive a decision, and when an implementation must be ready.